**Q: Beyond the financial statements, what valuation tables does an initiation report need under Anthropic's initiating-coverage skill?**

A: The quality checklist for that skill, in the equity-research plugin of anthropics/financial-services, lists several. The report needs a comparable companies table with a statistical summary showing max/75th/median/25th/min. It needs a DCF (discounted cash flow) calculation table of 30-40 rows and a WACC (weighted average cost of capital) calculation table of 8-10 rows. Two sensitivity tables are required as well. Finally, the checklist asks for 2-3 additional financial or competitive tables. All of these fall under the table requirements for the DOCX report.